Print-shop orders pass through two separate systems, one for paper stock and one for courier pickups, and each has its own tool server and login. The shop's developer keeps the two logins in separate stores. He has been planning one run per login, with glue code in between.

One Managed Agents session on Claude Platform can carry both. A vault holds credentials for the MCP server URLs that the agent declares, and `vault_ids` on `client.beta.sessions.create` is an array. A session can therefore attach a single vault, written as `[vault.id]`, or several. In the TypeScript SDK (beta namespace), with both vaults created beforehand:

```typescript
const session = await client.beta.sessions.create({
  agent: agent.id,
  environment_id: environment.id,
  async_tools: { type: "enabled" },
  vault_ids: [stockVault.id, courierVault.id],
});
```

Both server URLs are declared on the agent in `mcp_servers`, without auth. The brackets stay even when only one vault is attached.